# Troubleshooting: Claude Code's Search tool or `@file` mentions find nothing

**Symptom.** Claude Code is running, but its Search tool isn't finding files that exist in the project, or `@file` mentions (references to a file typed with `@` in a prompt) don't turn up the file you want.

**Likely cause.** Claude Code ships with its own copy of `ripgrep`, a search program. That bundled binary may not run on your system.

**Fix.** The repair has two parts, and both are needed: put a system copy of `ripgrep` on the machine, then tell Claude Code to use it in place of the bundled one.

1. Install the package for your platform. On macOS:

   ```bash
   brew install ripgrep
   ```

   On Ubuntu or Debian:

   ```bash
   sudo apt install ripgrep
   ```

   On Arch:

   ```bash
   pacman -S ripgrep
   ```

2. Set `USE_BUILTIN_RIPGREP` to `0`. You can define the variable in your shell environment, or you can add it to the `env` block of Claude Code's `settings.json`:

   ```json
   {
     "env": {
       "USE_BUILTIN_RIPGREP": "0"
     }
   }
   ```

**Check the result.** From your terminal, run `claude doctor` and read the Search line. A path to your system ripgrep on that line means the switch took effect. If the line still reads `OK (bundled)`, Claude Code hasn't switched, so look again at where and how you set the variable.